**Memory for Claude Managed Agents in TypeScript: two dates**

Developers giving Claude Managed Agents (CMA) memory from TypeScript have two Anthropic SDK releases to keep in mind. The public beta of Memory opened in the TypeScript SDK on 2026-04-23 with version 0.91.0. An agent memory beta header then arrived on 2026-07-02 with version 0.110.0, and its exact value is `agent-memory-2026-07-22`.